**503 on External Storage delete. Half-deleted state?**

No. When you delete the External Storage of a `draining` customer-owned S3 bucket through the Admin API, a 503 error means that nothing changed, so try the delete again later. The External Storage is Anthropic's record of a bucket used with Enterprise Frontier Safeguards (EFS, in beta).

Handle it separately from the 400 error with `external_storage_in_use`, which the first delete on a `draining` bucket returns and which calls for getting the External Storage and checking `status.removal_started`. After a 503, the delete hasn't finished, so the bucket and Anthropic's access to it must stay in place.